**Decision guide: does the Sumo Logic plugin match your task in Claude Code?**

The Sumo Logic plugin is an entry in the Claude plugin marketplace. Three questions show whether it fits a piece of work.

**1. Are you working in Claude Code?** The marketplace listing describes the plugin as Sumo Logic observability for Claude Code, so Claude Code is the product it is presented for.

**2. Is your task one of the five that the listing names?** Match the thing you are dealing with to the action the plugin offers:

| If the task concerns | The plugin's listed action is to |
|---|---|
| Dashboards | manage them |
| Security insights | review them |
| Alerts | check them |
| Incidents | analyze them |
| Logs | investigate them |

Each of these actions runs through the Sumo Logic MCP server. MCP is short for Model Context Protocol, and the listing names this server as the means by which the plugin does its work.

**3. Are you looking at the right listing?** The page is at claude.com/marketplace/plugins/sumologic-mcp. It shows the name Sumo Logic and carries the label "Anthropic verified".

As an example, a developer in Claude Code who wants to check alerts and then investigate logs in Sumo Logic has two tasks that both appear in the table. The same plugin covers them, along with incident analysis, the review of security insights and dashboard management.